Olu administers sign-ins for an architecture firm. A colleague asks him which person created one of the firm's agents, and he wants to know what the agent's record can tell him about a person.

The agent is a Managed Agents agent on Amazon Bedrock, managed with the `anthropic_beta_bedrock_agent` resource of the Anthropic Terraform provider. Under its `created_by` attribute, `person_actor` describes a person with two read-only strings. `issuer` is the person's identity provider. `subject` is the person's subject at that identity provider.

The two values belong together, since `subject` is defined relative to the provider that `issuer` names. Olu reads `created_by.person_actor.issuer` to learn which identity provider is involved, then `created_by.person_actor.subject` for the person's subject there. He cannot set either value in his configuration, because both are read-only.